Music lessons are Claire's business, and she is prototyping a practice assistant for her students. She wants it to show notation in the chat, read instructions aloud and write down spoken notes. So far she has been pasting links to separate websites for each job.

MCP Apps let a Model Context Protocol (MCP) server return interactive HTML interfaces that render directly in the conversation. The `modelcontextprotocol/ext-apps` GitHub repository includes ready-to-run examples close to what she needs:

- Media: `pdf-server`, `video-resource-server`, `sheet-music-server`, and `say-server` (text-to-speech)
- Utilities: `qr-server`, `system-monitor-server`, and `transcript-server` (speech-to-text)

Claire can start from `sheet-music-server` for notation, `say-server` for spoken output and `transcript-server` for turning speech into text. All of them sit in the repository's examples directory. MCP Apps is an extension to the core MCP specification, so her students need a client that supports it.